**Should I strip the "interrupted" block before continuing a Claude conversation?**

*My Claude Fable 5.2 agent stopped on `max_tokens` just after a tool call, and the last `thinking` block says the response was interrupted. Deleting it seems cleaner.*

Leave it in. That block is a progress update (a beta feature of the Claude API) standing in for the unfinished work. It can end a response that stops on `max_tokens`, `model_context_window_exceeded` or `stop_sequence` shortly after a tool call or result.

Continuing takes two steps. First, send the assistant message back unchanged, stand-in block included. Then add a `user` message holding a `tool_result` for each `tool_use` block in that assistant message; two tool calls need two results.